**I have the proxy cert and Dockerfile ready. How do I build and push the custom MCP tunnel gateway image?**

For a Claude Enterprise MCP tunnel, build on the published digest that you verified with cosign. Run this from the directory holding `forward-proxy-ca.crt` and the Dockerfile, which takes its base image from the `IMAGE` argument and copies in the certificate:

```bash
docker build --platform linux/amd64 --build-arg IMAGE=us-docker.pkg.dev/anthropic-public-registry/images/tunnel-gateway@<gateway-digest> \
  -t registry.example.corp/tunnel-gateway:<chart-version>-1 . &&
  docker push registry.example.corp/tunnel-gateway:<chart-version>-1
```

Change `linux/amd64` to the platform of your nodes or host, and `registry.example.corp` to your registry. The tag `<chart-version>-1` is an example: pick your own, and make it new for every build. If your inspection choice also needs the client image, repeat the commands with `tunnel-client` and `<client-digest>`.